**Handling a missing `reach` value**

`reach`, the Claude Enterprise Plugins API summary of how far a plugin version extends, can come back as `null` in two situations: the version was stored before components were recorded, or one of its skills' `SKILL.md` files or one of its command files could not be read. Treat `null` as unclassified, never as `contained`. An unreadable file does not hide an MCP server or a CLI, so a version that declares either is still `remote`. Otherwise, under today's rules, a version with such an unreadable file is `null` or `privileged`.